**A cache miss after adding "Answer in French" to the system prompt**

A tutoring app has built up many cached turns with Claude, then adds "Answer in French." to the end of its system prompt. On the next Messages API request, neither the system prompt nor the cached conversation is read from cache. The cause is the order in which prompt caching hashes a request: tool definitions, then the system prompt, then the message history. Text near the start of that prefix feeds the hash for everything after it, and the top-level `system` field sits right behind `tools`, ahead of `messages`.